Extended thinking (type `"enabled"`, deprecated) returns a 400 error on Claude Platform for these values:

- `budget_tokens` smaller than 1,024.
- `budget_tokens` equal to or larger than `max_tokens`, when interleaving (thinking between tool calls) isn't in use.
- `budget_tokens` larger than the model's context window, when interleaving is in use.
- `max_tokens: 0`, which means that cache pre-warming isn't possible with extended thinking.